**I reused my activities pager for Compliance API chats. Same `after_id` code, but the timestamps now climb instead of fall. Did I break something?**

Your code is behaving correctly. In Compliance API cursor pagination, two separate things determine what you see: the cursor parameter sets the page direction, and the endpoint's sort order sets the time direction. `after_id` advances to the next page in result order, whatever that order is.

Activities sort newest first, so `after_id` on the Activity Feed reaches older entries. Chats and chat messages accept the same `after_id` and `before_id` parameters, returned as `first_id` and `last_id`, but they sort oldest first. Name your helper's directions "next" and "previous" rather than "older" and "newer" if it serves both endpoint families.